**`ExitWorktree` and `discard_changes`**

`ExitWorktree` is the Claude Code tool that can remove a worktree, and version 2.1.326 (November 16, 2026) added a condition to that removal. The tool was changed to refuse while a background subagent or shell command may still be running in the worktree. One exception was kept: the refusal does not apply when Claude passes `discard_changes`.